**Q: I'm reviewing this for our security team. So sec-default isn't claimed to be airtight against a mod that runs the model's command early?**

Correct. The README for Claude Code's sec-default mod calls the check best effort and lists known limits. They include a command that is encoded, split, written to a file first or handed over in the environment; wrappers off the list it matches; other quoting or an added argument; and other MCP tools that run code. Also listed are a settings file's path built in pieces, links and other aliases of a path, a plugin's command hooks and MCP servers, and `$.http.fetch`. The README names `allowManagedModsOnly` as the control over a mod that means harm.